**Two reasons in my fallback credit logs confuse me: `continuation_only` and `temporarily_unavailable`. Do I just resend for both?**

Resending works for only one of them. Both are `reason` values in `usage.fallback_credit`, which reports whether a retry of a refused Claude request redeemed its token (fallback credit is in beta).

`temporarily_unavailable` says the API couldn't check the token. Send the same request again, unchanged.

`continuation_only` says server tools ran before the refusal and your retry didn't continue the response. An identical resend repeats that mistake. Add the refused response's `content` to the retry so that the fallback model continues from it.

In both cases the corrected attempt must arrive within 5 minutes of the refusal, because the token expires then.